When a background task finishes, its result enters the session as an injected turn that no new user prompt started. The TypeScript Agent SDK gives such turns, and prompts that an application declares as scheduled runs, an `origin` of `kind: "task-notification"` in `SDKMessageOrigin`. What raised the notification can be read from the optional `subkind`, available from Claude Code v2.1.213: `scheduled-trigger`, `peer-send-message` (v2.1.224 or later) or `external-event` (v2.1.330 or later). Two more optional strings, `fireReason` and `runId`, can accompany it.